**Tool names in Claude Code**

Claude Code's built-in tools have exact names such as `Bash`, `Edit`, `WebFetch` and `Agent`. These names are mainly for configuration: you write them when defining permissions and other settings that control which tools Claude may use. In conversation they are mostly unnecessary, because Claude decides for itself, for the most part, when a tool is called for. A request to run the tests or change a file does not have to mention `Bash` or `Edit`.